**Q: What does Cowork emit when a tool finishes? Need field names for a failure and latency alert.**

Cowork exports a `tool_result` OpenTelemetry event when a tool completes execution (Team and Enterprise plans). For your alert, use `success`, `duration_ms` (execution time in milliseconds) and `error` (the message, if the tool failed). Compare `success` as a string, since its value is `"true"` or `"false"`. The other attributes beyond the standard ones are `event.timestamp`, `event.sequence`, `tool_name`, `tool_use_id` (a unique identifier for the call), `tool_result_size_bytes`, `mcp_server_scope` (for MCP tools), `tool_parameters` and `tool_input`. Content capture settings affect the last two: `tool_parameters` can be absent without `toolDetails`, and tool inputs are included only as those settings allow.